**Could you walk me through, in order, how Claude works out where to write on a scanned form using the pdf skill?**

The pdf skill's FORMS.md (anthropics/skills repository) calls this Approach B, Visual Estimation, and lays it out in five steps:

1. Convert the PDF to images:
   ```bash
   python scripts/convert_pdf_to_images.py <input.pdf> <images_dir/>
   ```
2. Examine each page image and note rough pixel positions for labels, entry areas and checkboxes. These don't need to be precise yet.
3. Refine the coordinates by zooming, which means cropping a region around each estimated field position.
4. Create fields.json, the list of fields with their boxes and text, using `image_width`, `image_height` and the refined pixel coordinates.
5. Validate the bounding boxes with `python scripts/check_bounding_boxes.py fields.json` and fix any reported errors before filling.